**Toggled on Tunnel OAuth configuration for a Claude Enterprise connector and the form jumped to "Your own OAuth client". Bug? Am I stuck with it?**

That's the expected behavior. **Tunnel OAuth configuration** is the connector setting that holds the OAuth URLs for an MCP server reached through an MCP tunnel. When an Owner switches it on, the form selects **Your own OAuth client**.

The setting is used with either of two client options: dynamic client registration or your own OAuth client. So the automatic selection isn't your only choice, provided that your authorization server supports dynamic client registration. If you keep your own client, register it with the authorization server, set its callback URL to `https://claude.ai/api/mcp/auth_callback`, and note the client ID.